Private projects in a Claude Team or Enterprise organization can't be accessed by other members once the project's user has been removed from the organization. A member who wants to pass one on needs to adjust its permissions, either so that everyone in the organization can edit it or by inviting specific users with "Can edit" permissions. The new version of projects (beta) differs: those projects stay with the removed user's account, and other members can't open them.